**When a document has no creator to show**

A support engineer's report lists who created each document in a Claude project, and the script crashes on one entry where no person is given. The Claude Compliance API describes the creator in the `user` field, which appears in both `DocumentRetrieveResponse` (the reply with content) and `DocumentMetadataResponse` (the reply with metadata only). When present, it holds `id`, the user's tagged ID, and `email_address`.

The field is null in two cases: the creator's account has been deleted, or the creator is no longer a member of an organization the key may read. A null is therefore a defined result, and the script has to check for it. With the parsed response in `doc`:

```python
user = doc["user"]
creator = user["email_address"] if user is not None else "unknown"
```